A QA tester for a book club platform is writing test cases and asks how long the credential for joining an embedded Zoom call stays valid, and why its start time looks slightly earlier than the moment it was made.

In the partner-built Zoom plugin from anthropics/knowledge-work-plugins, the Pattern 3 signature example in the guide "Retrieve Meeting Details and Subscribe to Events" sets three time fields on the Meeting SDK signature, which is a JWT:

```javascript
const iat = Math.floor(Date.now() / 1000) - 30;
const exp = iat + 60 * 60 * 2; // 2 hours
```

`iat` is the current Unix time in seconds minus 30, which accounts for the earlier start she noticed. `exp` is `iat` plus 2 hours. The payload then includes `tokenExp: exp`, so `tokenExp` always equals `exp`. Her tests can check all three values against those rules.